To stop a broken subagent reply from reaching the main agent disguised as an answer, code inspects each reply first for missing fields, wrong types and extra fields relative to `templates/subagent_response.schema.json`. Two kinds of failure get different treatment. Nothing returned at all counts as an error, whereas content that says something but misses the shape goes through labelled low confidence, with a caveat saying it was not checked. In Anthropic's single-agent-loop-kit, this validation is the job of the tool that wraps the subagent, as step 4 of the skill specifies.